A compaction test can look healthy for the wrong reason. If one of its requests goes to a Claude model that can't read the thinking block it receives, the block is dropped and no error comes back. To rule that out, send the opening conversation, the compaction request (Claude API beta) and the follow-up to the same model, one that checks returned thinking against the conversation. The first model to do this prefix check is Claude Fable 5.1, addressed as `claude-fable-5-1`.